**Q: Arca plugin for Claude: how many tools, and what are they called?**

Four. The Claude marketplace listing for Arca FDA, Trials & PubMed (also called Arca Life Sciences) names these tools:

- `fetch_source_record`
- `list_datasets`
- `search_medical`
- `search_papers`

The listing gives only the names, without parameters or per-tool descriptions. It does describe the plugin as a whole: a free, read-only search of public regulatory, clinical and scientific records that Arca mirrors, with citations to original sources. None of the four tools can be used to file anything, since the plugin cannot file reports or submissions.